**The mismatch test stopped at the token limit instead**

A test of `schema_enforcement_failed` handling (Claude API, models later than Claude 5.5) can end at its token limit before the intended stop reason appears. The test sends this otherwise unsupported recursive schema:

```json
{"type": "object", "properties": {"next": {"$ref": "#"}}, "required": ["next"], "additionalProperties": false}
```

It costs what a normal request costs and exercises neither strict tool calls nor truncated JSON, because `content` is empty or contains just thinking, with or without streaming. To avoid the early stop, allow 1,024 tokens or more in `max_tokens`, spelled `maxTokens` in Java and PHP and `MaxTokens` in C# and Go.